The connection itself went through: an ecologist linked his lab's Linux server to Claude Science over SSH from the Claude desktop app and selected **Allow**. But when he asks for a plot of his bird survey counts, Claude can't run Claude Science code on the server.

There are two fixes, tried in order. First, update the Claude desktop app. If Claude still can't run the code, also turn on **Let Claude Science run code on this computer**. That switch is on the **Science** page in the desktop app's sidebar, under **Your computer**. If the sidebar doesn't show **Science**, look in **Settings > Capabilities**.

The switch's name may suggest that the analysis moves to his laptop, which has far less memory than the server. It doesn't move. The code still runs on the machine he connected over SSH.